**Q: Beginner here. An MCP server exposes a text document as a resource, and I'd like Claude to summarize it. Do I need to pull the text out and paste it into my prompt string?**

No, the Anthropic Python SDK converts it for you. `mcp_resource_to_content` turns a Model Context Protocol (MCP) resource into content that you place in a user message's `content` list, next to a text block with your instruction. The helper requires `pip install anthropic[mcp]` and Python 3.10+. Below, `client` is an `AsyncAnthropic` client and `mcp_client` is an initialized MCP `ClientSession`:

```python
from anthropic.lib.tools.mcp import mcp_resource_to_content

resource = await mcp_client.read_resource(uri="file:///path/to/doc.txt")
response = await client.beta.messages.create(
    model="claude-sonnet-5-6",
    max_tokens=1024,
    messages=[{
        "role": "user",
        "content": [
            mcp_resource_to_content(resource),
            {"type": "text", "text": "Summarize this document"},
        ],
    }],
)
```

Replace the `uri` value with your resource's URI.